A plugin with a correct-looking path and a valid manifest can still be missing from a Claude Agent SDK session. Two file-system questions remain. Can the plugin directory be read? Does it exist at that location? A nonexistent path gets skipped without stopping the session, so the plugin simply never appears in the init message's `plugins` list. Checking the directory's file permissions and confirming that it exists answers both questions.